Getting a refusal from Claude Opus 5.6 does not have to end the request, because it can be tried again on a different model. The retry can happen on the server through server-side fallback (beta), or in the calling application through client-side fallback. Three models are permitted as targets for a refused Claude Opus 5.6 Messages API request: `claude-opus-4-8`, `claude-opus-5`, and `claude-opus-5-5`.